Enum values, the fixed list of allowed values under a JSON Schema `enum` keyword, need two precautions with structured outputs on Claude 5.5 and earlier models, Claude Mythos Preview included. First, compare a returned value with the list case-insensitively. Second, avoid defining values that differ from each other only in capitalization. Both follow from the fact that these models might return a string whose capitalization differs from the schema, without any error.